# Reference card: what a bash call returns in the orchestration mode example

Anthropic's orchestration mode example for the Claude API (Python SDK, `claude-opus-5-6`) fans tasks out to parallel subagents that check facts with a shell. The shell is the Anthropic-defined bash tool, and its declaration needs just two fields:

```python
BASH_TOOL = {"type": "bash_20250124", "name": "bash"}
```

Execution is the application's job. Its own code runs each requested command on the local machine, unsandboxed, with whatever permissions the launching process has.

## Dispatch

A tool-use block goes first to this function, which looks at the `restart` and `command` inputs:

```python
def handle_bash_block(block) -> tuple[str, bool]:
    if block.input.get("restart") is True:
        return "Shell restarted.", False
    command = block.input.get("command")
    if not isinstance(command, str) or not command:
        return "bash error: no command was provided.", True
    return run_bash(command)
```

`run_bash` executes the command and returns `(output, is_error)`, where the output is stdout and stderr joined together.

## Outcomes

| Situation | Text returned | `is_error` |
|---|---|---|
| `restart` is `True` | `Shell restarted.` | False |
| `command` absent, empty or not a string | `bash error: no command was provided.` | True |
| Command exceeds the time limit | `command timed out after 60s` | True |
| Nonzero exit status N | `(exit code N)` line, then the output | True |
| Nothing printed | `(no output)` | Set by the exit status |
| Output too long | Cut text plus `(truncated at 8000 chars)` | Set by the exit status |

## Limits

Two constants bound every call. `BASH_TIMEOUT_SECONDS` is 60, and `TOOL_RESULT_MAX_CHARS` is 8000. The character cap exists so that a runaway command cannot flood the model's context window. Truncation keeps the first 8000 characters and is not itself treated as an error.